The "Report a bug" form in the Model Context Protocol (MCP) specification repository is the route for people outside the `modelcontextprotocol` GitHub organization who want a small fix to the specification or docs. For a typo, a broken link or a small specification bug, opening an issue with this form and describing the fix is enough. Other changes are raised in the channel of the relevant working group or in `#general`. From either starting point, a member or maintainer can pick the change up.